**Who owns the request budget when there is no parent organization**

Three Admin API keys calling `/v1/compliance/*` from an organization that sits under no parent still have only 600 requests per minute among them. With no parent to hold the Claude Compliance API's budget, the organization holds it directly, and each of its Admin API keys draws it down. This is how the limit works for a standalone Claude Console organization.